The Gusto plugin, listed in the Claude marketplace as a way to connect Claude to a Gusto account, includes five tools named for the company and its onboarding:

- `create_company`
- `get_company`
- `get_departments`
- `get_company_onboarding_status`
- `get_company_onboarding_package`

Four of these names start with `get_`, while `create_company` is named for creating something. The last two are the ones that refer to onboarding.